With one free hour between meetings, Dana, a recruiter, wondered whether she could realistically teach Claude her candidate-screening routine that afternoon or whether it was a weekend project.

Anthropic offers an estimate in its January 29, 2026 announcement of "A complete guide to building skills for Claude." A skill is a workflow taught to Claude once and then applied consistently. Anthropic says to expect about 15-30 minutes to build and test a first working skill using the skill-creator. The estimate carries a condition: it assumes the person already knows the top 2-3 workflows they want to automate. Dana should settle on those few workflows first, for example her screening routine and one or two others, and then use the skill-creator to build and test the first skill.